**Q: We just created a Claude workspace and nobody has customized any limits on it. Will the Rate Limits API have anything to show me for it?**

Yes, provided you pass `include_inherited=true` to `/v1/organizations/workspaces/{workspace_id}/rate_limits`. Without that flag the endpoint lists only overrides, meaning limits stored on the workspace itself. With it, `data` holds one entry for every rate limit group that meets two conditions: the group applies to the workspace, and the organization has a value for it. Whether the workspace overrides anything in the group doesn't matter.

A model group, which is a set of models sharing limits, applies when the workspace can access at least one of its models. Access to `claude-opus-5-6` alone would be enough for a group that contains both `claude-opus-5-5` and `claude-opus-5-6`.